Parents using a swim school's portal report that the lesson calendar loads forever. The QA agent, on `claude-opus-5`, takes screenshot after screenshot of the same loading wheel.

The browser use tool (`browser_toolset_20260801`) offers `read_network` for this. It is an optional member tool, disabled by default, to be enabled only when the application's executor implements it and the task needs it:

```json
{
  "type": "browser_toolset_20260801",
  "configs": { "read_network": { "enabled": true } }
}
```

A call returns the tab's network requests as text. Each request takes one line showing method, URL, status, MIME type, and timing, so Claude can identify the failed calendar request without more screenshots.

The page controls those entries, and they often hold secrets such as tokens in request URLs. Before returning them, the executor should redact credential-like values it doesn't want in Claude's context and shorten very long entries.